**Why Remote Control session names start with a hostname**

A Remote Control session in Claude Code may carry a name such as `myhost-graceful-unicorn`. The leading part is the machine's hostname, which release 2.1.92 began using as the default prefix for these names. The hostname is only a default, and a user who wants a different prefix can supply one with the `--remote-control-session-name-prefix` flag.